A developer at a school district is asked for a helper that looks up science standards online and judges which ones truly fit a unit, rather than listing everything it finds.

A Claude Managed Agents research agent suits this: web tools for the lookup, and high effort for the judgment. With the Anthropic Python SDK (`anthropic>=0.118.0`):

```python
import anthropic

client = anthropic.Anthropic()
MODEL = "claude-sonnet-5-5"
RESEARCHER_SYSTEM = "You research US middle school science standards."

standards_researcher = client.beta.agents.create(
    name="standards_researcher",
    description="Finds the NGSS standards and documented misconceptions for a science topic.",
    model={"id": MODEL, "effort": "high"},
    system=RESEARCHER_SYSTEM,
    tools=[
        {
            "type": "agent_toolset_20260401",
            "configs": [{"name": "web_search"}, {"name": "web_fetch"}],
        }
    ],
    betas=["managed-agents-2026-04-01"],
)
```

The `configs` list of the `agent_toolset_20260401` toolset names `web_search` and `web_fetch`, and `effort` sits inside `model`. Managed Agents is in beta, hence the `betas` argument. If the response echoes `effort` as `None`, the organization's beta header doesn't carry the feature yet; the field was dropped without an error.